A freelance documentary researcher has spent three years filing interview scraps, article summaries and half-formed ideas into a note-taking app. Each time she opens a chat with Claude, she has to paste in the background again, and she wonders whether Claude could simply work from what she has already written down.

Her notes are in Mem, and Mem is listed in the Claude Marketplace, where it is described as "The AI notebook for everything on your mind". According to that listing, connecting a Mem knowledge base gives Claude the full context of the user's "second brain", meaning the store of notes a person keeps outside their head. She opens the Mem page in the Claude Marketplace, chooses Add to Claude, and connects her knowledge base. From then on she can ask Claude to search those notes for context instead of copying passages across by hand.